**Switching my cURL script from signed requests to a Bedrock token: what do I delete?**

*It currently uses `--aws-sigv4`. I assumed the token gets added on top of the signature.*

The token replaces signing. For direct HTTP requests to Claude in Amazon Bedrock, remove the request-signing parts, such as cURL's `--aws-sigv4` and `-u` options and the `x-amz-security-token` header. Then send the bearer token, which AWS calls an Amazon Bedrock API key, in one of two ways:

```
x-api-key: <token>
```

or

```
Authorization: Bearer <token>
```

Both forms are accepted on requests to `/anthropic/v1/messages` on the `bedrock-mantle` endpoint. A short-term token works only in the AWS region where it was generated.